Three features of a car-repair quoting app use three models: fault explanations run on Claude Sonnet 5.5, customer emails on Claude Sonnet 5, and parts tagging on Claude Haiku 5.5. The owner wants everything on Claude Sonnet 5.6 and asks which rates in the budget sheet change.

Two rows keep their rates. Claude Sonnet 5.6 has the same price per token as Claude Sonnet 5.5, and its input and output prices equal those of Claude Sonnet 5.

The tagging row goes up, because Claude Sonnet 5.6 costs more per token than Claude Haiku 5.5. It also costs more per token than Claude Haiku 4.5, and in a move from that older Haiku model the same text produces about 30 percent more tokens.